**My manager asked what spending ceiling the weekly digest agent has. Where do I look, and how do I read it?**

Look at the `budget` key of the `Weekly field digest` deployment, part of the Field monitor quickstart for Claude Managed Agents. The answer for your manager is $5.

```yaml
budget:
  type: limit
  max_list_cost:
    currency: USD
    amount: "500"
```

`type: limit` makes the budget a cap, and the `max_list_cost` object states that cap as a currency and an amount. The currency here is `USD`. A Managed Agents budget amount is counted in cents, so `"500"` means 500 cents, or five dollars. The quickstart writes the amount as a quoted string.